**`terminal_slash_commands` in the system init message**

`terminal_slash_commands` is a field of the system init message in the Claude Agent SDK for TypeScript. It was added in version 0.3.229. Its purpose is to let Remote Control clients hide commands that are oriented toward the terminal. A Remote Control client reads the field from the init message when deciding which slash commands to leave out of its display.